Deploying AI solutions efficiently while maintaining security standards is the aim of a group that coordinates knowledge sharing between industry teams at a Japanese consulting and IT solutions firm. That firm applies generative AI in the securities, banking, distribution and manufacturing sectors, as Anthropic's case study reports. The coordinating group is the AI Center of Excellence at Nomura Research Institute (NRI).